The `/kb-article` skill in Anthropic's customer-support plugin drafts knowledge base articles, and its description names four occasions for using it. One is a ticket resolution worth documenting for self-service. Another is a question that keeps coming up. The remaining two are a workaround that needs to be published and a known issue that should be communicated to customers.